A revenue operations manager named Tomás keeps hearing the same complaint from his team. What the company knows about a customer is scattered: some of it sits in the customer database, some in records of calls, and some in email threads. He is looking at tools that claim to pull those pieces together, and he wants to know what each one draws on.

The Actively plugin's listing in the Claude marketplace answers that for Actively AI's per-account agents. According to the listing, the agents synthesize across two kinds of input. The first is a company's internal context, with CRM (customer relationship management) data, call transcripts and emails given as examples. The second is external signals, which the listing does not itemize. The stated result is actionable intelligence, and the plugin lets users reach those agents directly inside Claude.